**The script and its agents: one run, two levels of access**

Suppose an agent on a self-hosted Claude Managed Agents server is given several hundred documents to review. With dynamic workflows (beta), it might write a script that starts one agent per document and merges their findings. The server runs the script in the background as a workflow run. Two kinds of actor are now at work, and their access differs.

| | The script | The agents it starts |
|---|---|---|
| Where it runs | Inside the server's process | As threads of the same session |
| Credentials | Blocked by the interpreter | Those of the session's agent, for an agent that the script defines |
| Other access | No files, network, other programs, environment variables or other sessions | The session agent's tools and permission policies, for an agent that the script defines |

The script coordinates. An interpreter enforces its limits, and no sandbox surrounds that interpreter. No other code written by an agent executes within the server's process.

The agents review the documents, and the interpreter's limits on the script don't describe them. If the session's agent has a credential and a tool, an agent defined by the script has them too, under the same permission policies.

An operator should expect this arrangement without having configured it. The server ships with dynamic workflows enabled, and an agent of multiagent type `multiagent_20261001` has them unless its definition says otherwise. That agent can decide by itself to launch a run. An organization that doesn't allow agent-written code to run outside a sandbox should therefore turn dynamic workflows off; one that accepts such code can keep them on.